**Lesson: a declaration is a promise that someone must keep**

In Claude Managed Agents (beta), adding a custom tool to an agent's `tools` describes the tool without implementing it. Here is a complete entry:

```json
{
  "type": "custom",
  "name": "get_order_status",
  "description": "Look up an order in the internal fulfillment system by order ID.",
  "input_schema": {
    "type": "object",
    "properties": {
      "order_id": { "type": "string", "description": "The order ID" }
    },
    "required": ["order_id"]
  }
}
```

Four fields sit side by side. `type` marks the entry as custom, `name` and `description` identify it, and `input_schema` describes the arguments. In this schema the input is an object, `order_id` is a string, and the `required` list makes it mandatory.

None of these fields executes anything. Execution belongs to your code, which in a self-hosted sandbox can be the worker. The agent signals a call by emitting `agent.custom_tool_use`, and it holds until your side returns the corresponding `user.custom_tool_result`.

Consider what follows when the promise is broken. A worker responds only to tools registered with it. Should the entry above be declared while no worker or client serves it, the session stops with `requires_action` and stays that way until a result is posted.

Keeping the promise involves more than running the function. Each custom tool call has a permission outcome. The SDK worker acts on that outcome in certain SDK versions, and a worker you write yourself should do likewise.

*Check your understanding.* An agent carries the entry above, and the worker registers only the built-in toolset. What does the session report? It reports `requires_action`, because nothing serves `get_order_status`.